**Q: Does Claude prompt before an image search? I was thinking of requiring approval for web search so that image searches get a prompt too.**

Requiring approval as an administrator removes image search instead of adding a prompt. In Claude Desktop on third-party (3P), version 20.10192.0 or later, Brave image search runs without asking by default. Claude asks first in two cases: the user has set the search server to **Needs approval**, or `mcpPersistentAlwaysAllowEnabled` is `false`, which means standing approvals are off.

Image search is unavailable altogether when the administrator turns off web search or requires approval for it, or when the user has blocked the search server. Claude can't search for images in Code sessions either.